**Receiving inference data in an organization's own bucket**

Anthropic can write inference data into a bucket that sits in the organization's own cloud account. The writes come from every Workspace to which the bucket is attached, so a bucket attached to several Workspaces receives data from each of them. In the Claude API this kind of bucket is called External Storage. It is a beta feature, it appears in responses as a `BetaExternalStorage` object, and its activation endpoint lives under the path `/v1/organizations/external_storage`.